Account and migration guidance written for Claude Platform on AWS does not describe every Claude purchase made on AWS Marketplace. One such purchase is a plan for the Claude chat product, managed at claude.ai, with its own account and migration behavior. It is a claude.ai plan and not an API platform. That product is Claude Enterprise procured through AWS Marketplace.